Because they contain critical patterns and anti-patterns that affect the approach, four reference files are meant to be read before any work on a pitch deck template begins, not after a problem appears. Formulas for checking figures such as CAGR and consensus are in `calculation-standards.md`; XML patterns for PowerPoint tables, shapes and arrows are in `xml-reference.md`; mapping content onto common slide types is handled by `slide-templates.md`; and rules for text, bullets, tables, charts and alignment sit in `formatting-standards.md`. This up-front reading is an instruction to Claude from the pitch-deck skill in the anthropics/financial-services repository.